An IT administrator at a software company already distributes a standard set of add-ons to engineers who use Claude Code in the terminal. Some teams are moving to the graphical app, and she wonders whether she must roll everything out a second time. She doesn't. Those add-ons are plugins, reusable packages that add skills, agents, hooks, MCP servers, and LSP configurations. When an organization manages plugins centrally, they are available in local sessions of the Claude Desktop app's Code tab in the same way as in the Claude Code CLI. There is one exception she should check: under the `disableSideloadFlags` setting, the desktop app withholds some plugins, and those won't be available in local Desktop sessions. If an engineer reports a missing company plugin, that setting is a likely place to look.